Helen's firm has its private-investment platforms connected, but the system holding clients' liquid portfolios is missing today. She asks whether her pre-meeting summary is lost entirely. With the alts-brief skill in Anthropic's Claude for Financial Advisors plugin, it is not. The skill pulls the alternative-investments book (Step 1) and the liquid and IPS target picture (Step 2) in parallel, because the two steps read different systems and share no state. One missing source degrades only its own section of the brief, never the other, so Helen's alternatives section does not depend on the absent system. The skill also tells Claude to say, before starting, what it is gathering and why. That way a slow pull across several platforms does not look to Helen like a silent hang.